An up-to-date Claude Code plugin can still have an unfinished dependency install in its cached copy. From Claude Code v2.1.287, running an update can attempt that install again even though no newer version exists. A script may therefore see exit code `1` and the message `Failed to update plugin "formatter@my-marketplace"`, with a reason, for a plugin that is current: the retry failed. Earlier versions only reported the latest version and attempted no retry. The command that performs it is `claude plugin update`.

```bash
claude plugin update formatter
```